**Async tools: direct calls and two excluded setups**

Async tools behave differently once Claude Managed Agents is self-hosted. An agent that has them makes each call itself instead of writing a script. Whether to use them at all depends on how the server reaches the model. With a model gateway, create sessions without async tools, and do the same when the inference provider is Amazon Bedrock in AWS GovCloud.